**In Claude Enterprise, is there a way to have a role's conversations begin at a particular effort level, separate from the maximum they're allowed?**

There is. Admins can set a default effort level for a role's default model, and new conversations then start at that level. Effort level means how much thinking Claude applies to each response. You can choose either Anthropic's recommended default or a specific level, on the role's Models tab under Organization settings > Roles. The default has one constraint: it can't be higher than the effort cap for that model, which is the maximum level members of the role may select.